**What does "remote session" mean in Anthropic's Compliance API? I keep seeing the term in the endpoint paths.**

In Anthropic's Compliance API, a remote session is a Cowork session that runs in an Anthropic-managed cloud environment. The word "remote" appears in the endpoint paths under `/v1/compliance/apps/sessions/remote`. One endpoint at that path lists these cloud-hosted Cowork sessions, and a second one, ending in `/{claude_remote_session_id}/messages`, returns the transcript of a single one. Whenever the Compliance API says "remote session", read it as a Cowork session hosted in a cloud environment that Anthropic manages.